PwC says it pairs its deep sector insight with Claude's agentic intelligence to reimagine how clinical, regulatory and commercial teams operate. In its statement on Anthropic's Claude for Life Science Teams page, PwC also sets out its position on responsible AI, which it regards as "a trust imperative" rather than just a technology opportunity.